Oluwaseun administers a lab of Windows machines. Months ago he allowed sandboxed programs to reach local servers on one of them, and now he wants to shut that off again.

In Anthropic Sandbox Runtime (srt) on Windows (alpha), the loopback mode is set at install time and applies to the whole machine. The network filters need an administrator, so the only way to change the mode is to run `windows-install` again from an elevated prompt. Like any other change to an existing install, the reinstall needs `--force`. Leaving out `--allow-loopback` closes loopback:

```powershell
npx @anthropic-ai/sandbox-runtime windows-install --force
```

To open it on an existing install, he would include the flag:

```powershell
npx @anthropic-ai/sandbox-runtime windows-install --allow-loopback --force
```